**Q: I've used `CLAUDE_CODE_DISABLE_NONESSENTIAL_TRAFFIC` for a while. My understanding is that it also skips the connection warm-up at startup. Correct?**

Correct, starting with Claude Code 2.1.290. That release changed the `CLAUDE_CODE_DISABLE_NONESSENTIAL_TRAFFIC` variable so that it also skips the startup connection warm-up, in addition to what it already did.

A separate network change shipped in the same version and concerns MCP startup behind a network proxy. When the proxy blocks an MCP server, returning HTTP 403, Claude Code no longer retries that server three times. So 2.1.290 removes the warm-up when the variable is set, and removes the three retries when a proxy blocks a server with a 403.